**I'm writing a runbook. What's the order of operations for swapping a CA and key that we supplied to our MCP tunnel?**

For a Claude Enterprise MCP tunnel where you provided the certificate authority (CA) and its key, prepare first, including room under the limit of two CAs. Then:

1. Print and record the old CA's fingerprint.
2. Create the new CA.
3. Add it to the tunnel, working with an Owner.
4. Issue a server certificate from the new CA.
5. Check that certificate, then restart or reload the proxy.
6. Move the new `ca.key` into your secrets manager.
7. With each install serving the new certificate, test the tunnel with a tool call.
8. Have an Owner revoke the old CA.

On Helm, finish by deleting the old CA's Secret in each cluster.